The Verification Portal is where a platform links Google Cloud projects to its Anthropic organization for Enterprise Frontier Safeguards (EFS), a beta on Claude models on Google Cloud (Google managed). You can't unlink a project yourself, so confirm which Anthropic organization you're signed in to before linking. Avoid any project that already serves production traffic, because its requests can be refused during setup. When another of your Anthropic organizations uses the project, ask your account team first.